An organization on a Team or Enterprise plan can choose which model new local sessions begin with in the Code tab of Claude Desktop. The `env` block of managed settings is not the place for this, because it can't select a model for Desktop's local sessions. The starting model ID belongs in the managed setting named `model`.